After a rebrand, half the charts in a sportswear company's Claude usage dashboard went blank. The developer had matched records to business units by their display names, and the names changed.

Matching should use the `uuid` that the Compliance API's List organizations endpoint (`GET /v1/compliance/organizations`) returns for each organization. It is the canonical identifier for downstream lookups, and the identical bare value, such as `91012d09-e48b-438e-a489-1bebfd8fa6f9`, appears in three other places:

- the `{org_uuid}` path parameter on per-organization endpoints, as in `/v1/compliance/organizations/{org_uuid}/users`
- `organization_uuid` on Activity Feed, chat, project, and session records, which joins directly to `uuid`
- `organization_id` in the Effective organization settings response

Be careful with `organization_id` elsewhere. On Activity Feed, chat, and project records it names the same organization in `org_`-prefixed form, so it is not the same string as `uuid`.